**Decision guide: choosing a referee for behavior matching**

The last of the six steps in Anthropic's code migration process for Claude Code, published July 16, 2026, checks that the ported program behaves like the original. Anthropic's best practices say verification should be mechanical, with a script such as a compiler, a diff or a test suite acting as referee. Which script you use depends on what you have.

**If you have a usable test suite:** Shard the translated, compiled and smoke-tested files and run the suite against them. Send failures to "fixer agents," which examine each failed test against both the old and new codebases. Have adversarial reviewers check what the fixers change.

**If you have no built-out or ported suite:** The step can still go ahead. Anthropic's advice is to have Claude build the referee you could not inherit. Mike Krieger, co-lead of Anthropic Labs, did this for his Python-to-TypeScript migration. At his request Claude wrote a small script that put 7 real-world scenarios through the port and the Python original, and the outputs were diffed. A separate fix agent took each failing scenario, and the loop continued until all seven passed.

**If you are weighing the cost of review:** Anthropic recommends making review adversarial. It says this approach allows for longer-running tasks and is often worth the token consumption.

**In either case:** The original codebase is the ground truth against which the new one is judged.